Writing "PIA needed" in a review memo is not enough when a product launch touches personal data; the privacy impact assessment (PIA) work has to actually be started. In Anthropic's claude-for-legal repository, Claude runs `/privacy-legal:use-case-triage [feature]` for such a launch. A triage result of PIA REQUIRED, or of DPIA MANDATORY (data protection impact assessment), leads Claude to run `/privacy-legal:pia-generation [feature]`. This two-step sequence is the privacy handoff of the product-legal plugin's `launch-review` skill.